**`effort` sits inside `output_config`**

`effort` is passed to `client.messages.create(...)` in the Anthropic Python SDK as a key of the `output_config` dictionary. A sentiment classification call pairs the value `"low"` with `claude-haiku-5-5`, the model reserved for simple, speed-critical tasks, and sets `max_tokens` to 1024:

```python
simple_response = client.messages.create(
    model="claude-haiku-5-5",
    max_tokens=1024,
    output_config={"effort": "low"},
    messages=[{"role": "user", "content": "Classify this as positive or negative"}]
)
```

The model costs $0.10 input and $0.50 output per 1M tokens.